**The end-of-course feedback form in Claude Academy**

The feedback form that can appear at the end of a Claude Academy course has no connection to the completion badge. Academy issues the badge at the moment the final required quiz is passed, which comes before any feedback step. Closing the tab without submitting the form therefore doesn't cost the learner the badge. It should already be listed on the Your learning page.